**When a change made inside Claude Code reverts and file permissions aren't to blame**

A setting changed from within Claude Code can revert in new sessions even though nothing blocks writes to your user settings. The change may have been scoped to one session, in which case it was never meant to carry over. The other possibility is that the value was saved but loses on precedence, because a level above it defines that key too, such as a project's `.claude/settings.json` or your organization's managed settings. Test both explanations once you've confirmed that `~/.claude/settings.json` is writable.